Every night a furniture catalog team continues multi-turn product-description conversations through the Message Batches API, and every submission returns 200. The team takes that as proof that its habit of rewriting earlier turns is harmless. It isn't proof: the Message Batches API returns 200 whether or not a request gets the error from the preserved-thinking check, which rejects `thinking` blocks whose preceding conversation changed. The status shows neither that the check passed nor that it went unenforced.

The enforced path is proven by the probe script's self-test, which mints a thinking block, replays it unchanged, then replays it with the first user message edited:

```text
python3 shared/preserved-thinking-migration/drop_block_probe.py --self-test --model <the target model id> --yes --mode error   # expect the 400 instead
```

It sends three billed requests to `/v1/messages`, works first-party only, and belongs on a test key, never on production traffic.